**`permissions.webFetchAllowRulesSkipAsk` (Claude Code managed setting)**

`permissions.webFetchAllowRulesSkipAsk` was added to Claude Code's managed settings in version 2.1.345, released December 10, 2026. With it, Claude fetches the sites that you allow without asking first. That holds even if a permission rule makes Claude ask about all other sites.